**Q: What problem does the Files API actually solve for preserved thinking? A colleague pitched it as a way to shrink image-heavy conversations.**

It solves byte drift, and your colleague's use won't work. On Claude API models with preserved thinking, such as Claude Fable 5.2, `thinking` blocks are checked against the earlier conversation, so content has to stay the same between turns. An image re-fetched from a URL or an upload that gets re-encoded can come out with different bytes. The Files API, where you reference content by `file_id`, is meant for those cases.

A `file_id` does not reduce the tokens an image costs, so it is no substitute for an image cap. To make many images affordable, downscale them before the first request that carries them.